**The `(value unserializable)` marker**

`(value unserializable)` is the marker that clients on Claude Code v2.1.234 or later relay in place of an `input_preview` field value they can't serialize safely, such as a circular structure or an extremely large array. `input_preview` holds the tool's arguments in a permission request sent to a channel, an MCP server that relays approval prompts. The server still receives the field's key, and the preview's other fields are unchanged. Channels are in research preview.